**Q: I assume `mime_type` varies from one project document to the next in the Claude Compliance API, and `size_bytes` is a character count. Do I have that right?**

Neither assumption holds. In `DocumentMetadataResponse`, the object for `GET /v1/compliance/apps/projects/documents/{document_id}/metadata`, the two fields are defined as follows:

```
mime_type: "text/plain"
size_bytes: number
```

The `mime_type` field gives the MIME type of the document content, which is always plain text, so its value is always `"text/plain"`. There is no need to branch on it. The `size_bytes` field counts bytes, not characters: it is the size in bytes of the document content when encoded as UTF-8.